The **Public client** option in the Claude Console lists browsers, but a browser-only app shouldn't select it when adding Sign in with Claude (beta). The token endpoint doesn't support CORS (cross-origin resource sharing). An app that runs only in a browser should add a back end, a server that the developer runs, and register as a confidential client.